**`other.kind()` in a `MessageBatchResult` match (Rust)**

`other.kind()` reports the outcome of a batched request that a `match` did not handle by name. Requests in the Claude Message Batches API finish as succeeded, errored, canceled or expired. Anthropic Rust SDK code that gives `MessageBatchResult::Succeeded` and `MessageBatchResult::Errored` their own arms can leave canceled and expired requests to a final `other =>` arm.

```rust
let id = line.custom_id;
match line.result {
    MessageBatchResult::Succeeded(result) => println!("[{id}] {:?}", result.message.stop_reason),
    MessageBatchResult::Errored(result) => {
        eprintln!("[{id}] {:?}", anthropic::ErrorEvent::from(&result.error).kind());
    }
    other => eprintln!("[{id}] {}", other.kind()), // canceled or expired
}
```